NVIDIA DOCA is a plugin in the Claude marketplace, listed at claude.com/marketplace/plugins/nvidia-doca. It provides NVIDIA DOCA skills for four kinds of work on applications: developing them, deploying them, operating them, and debugging them. The hardware it targets is BlueField DPUs and ConnectX networking devices. Its listing describes it as "NVIDIA DOCA skills for developing, deploying, operating, and debugging applications on BlueField DPUs and ConnectX networking devices."